A platform engineer preparing to roll out a frontier model asks where her own safety effort should go: into the model, or into what surrounds it. JetBrains CTO Vladislav Tankov described his company's division of labor to Anthropic in August 2026, in an interview about Claude Fable 5. JetBrains is not trying to create the safest model itself, he said, and it expects the red teaming (adversarial testing) and other work on Anthropic's side to be enough to believe the model is safe. JetBrains's part is a systematic approach to deployment, where Tankov said it can guarantee safety. It builds infrastructure and a safety net around the model and the harness, the software that runs it, and leaves the model itself untweaked.